JSON escaping in tool inputs is not identical across Claude model versions. Specifically, the escaping of Unicode and of forward slashes in the serialized input differs from one version to another. For applications using tools on the Claude API, the visible symptom is that string comparison on tool inputs fails with newer models. Parsing the input as JSON, rather than matching its raw text, avoids the problem.